**I was poking around the Claude Agent SDK for Python repo and noticed the S3, Redis and Postgres session stores sit in `examples/`. Does that mean they're untested leftovers?**

They are tested, and the location is deliberate. Keeping these `SessionStore` adapters in `examples/` instead of `src/` lets the SDK package avoid heavyweight optional dependencies such as the backend clients.

The repository's test suite imports and exercises them to prove that the `SessionStore` protocol, the interface for storing session transcripts, generalizes beyond the in-memory default. Each of the three adapters passes the full 13-contract conformance suite. They remain reference code, though: they aren't packaged with the SDK and aren't maintained as production code.